At a small consultancy, one operations lead has poured ratio analysis, brand rules and report formatting into a single bundle of instructions for Claude. A second bundle for another team repeats half of the same text, and each edit has to be made twice.

Custom skills, the expertise packages an organization builds for Claude, work best under single responsibility: each skill focuses on one area of expertise and lives in a clearly named, single-purpose directory. She can split the bundle like this:

```
custom_skills/
├── financial_analyzer/
│   └── SKILL.md
├── brand_guidelines/
│   └── SKILL.md
```

When a job needs both, such as a branded financial report, the Claude Cookbook recommends skill composition, which means combining several skills rather than building one mega-skill. The brand rules then exist in one place, and the duplication goes away.